Every Monday, Lucía opens the stand-up at her customer support software company with a day-by-day view of last week's Claude token consumption. She would like one function that takes a number of days and does the date arithmetic for her.

The Messages Usage API of the Claude Usage & Cost Admin API handles this with four query parameters sent to `usage_report/messages`, authenticated with an Admin API key. For the last N days, `ending_at` is the start of the current UTC day, `starting_at` is that time minus N days, `bucket_width` is `"1d"` so that usage is aggregated per day, and `limit` is N. In Python:

```python
from datetime import datetime, time, timedelta

def daily_usage_params(days_back=7):
    end_time = datetime.combine(datetime.utcnow(), time.min)
    start_time = end_time - timedelta(days=days_back)
    return {
        "starting_at": start_time.strftime("%Y-%m-%dT%H:%M:%SZ"),
        "ending_at": end_time.strftime("%Y-%m-%dT%H:%M:%SZ"),
        "bucket_width": "1d",
        "limit": days_back,
    }
```

Lucía keeps the default of 7 for her weekly view.